**Q: Minimum `ant` version for memory stores in a self-hosted Claude Managed Agents sandbox? SDK alternatives?**

You need `ant` CLI 1.33.0 or later. The alternative is `EnvironmentWorker` from the Python, TypeScript, or Go SDK. Either one gives you a worker that mounts memory stores, which means that it downloads each store into the sandbox and syncs the agent's changes back.

Check one more requirement if your own code launches the worker. A work item is what the worker claims in order to serve a session, and it has a secret. Your launching code must forward that secret to the worker. All of this is in beta on the Claude API (`managed-agents-2026-04-01`).